`client.Organization.Plugins` is the Anthropic Go SDK resource for managing an organization's plugins. Five methods sit directly on it: `New`, `Get`, `Update`, `List` and `Delete`. Three sub-resources hang below it as well: `Versions` for a plugin's versions, `InstallationSettings` for its installation settings, and `Shares` for its shares. Each sub-resource is reached by extending the same path.

```go
client.Organization.Plugins
client.Organization.Plugins.Versions
client.Organization.Plugins.InstallationSettings
client.Organization.Plugins.Shares
```